**Is `oauth.scope` an array? And can I skip it? (Claude Desktop on 3P, managed MCP server)**

It's a single string with the scopes separated by spaces. In a remote `managedMcpServers` entry you can often skip it: when it's unset, the app requests the scopes that the MCP server advertises.

Three settings make it mandatory:

- `tenantId` is set, as for a single-tenant Entra app.
- `autoConnect` is used to sign people in without a Connect press.
- `omitResource` is used, so no OAuth `resource` parameter is sent.

This entry sets `tenantId`, so it has to name its scopes:

```json
{
  "oauth": {
    "clientId": "<client-id>",
    "tenantId": "<tenant-id>",
    "scope": "openid api://<app-id>/<scope>"
  }
}
```